**Field names for the cross-thread message events? Writing a parser.**

Claude Managed Agents (beta) has two such events in multiagent sessions, and both hold the message in `content`. They differ in how they name the other thread:

| Event | Other thread's ID | Other agent's name |
|---|---|---|
| `agent.thread_message_sent` | `to_session_thread_id` | `to_agent_name` |
| `agent.thread_message_received` | `from_session_thread_id` | `from_agent_name` |

The sent event points to the destination with `to_` fields, and the received event points to the origin with `from_` fields. The remaining party is the thread whose stream delivered the event, so your parser should record which stream it was reading. That stream is the coordinator's only when it is the primary, session-level one.